`main.log`, in the logs folder of Claude Desktop on third-party (3P), is the file to open when a design system doesn't appear. Organizations share design systems, which are brand and style templates for Design and Slides, as plugins in a plugin marketplace. Search the log for the plugin's name together with `unpinned`, `external` or `unverified`. Each word corresponds to its own fix: pinning the marketplace, moving the plugin into the marketplace's repository, or adding the archive's `sha256`.